Two different fields named `text` show up when a text block streams from the Claude API over raw HTTP as Server-Sent Events (SSE), and only one has words in it. The first, in `content_block_start`, is the empty string `""` and sits beside a `content_block.type` of `text`. The words follow in `content_block_delta` events:

```
data: {"type":"content_block_delta","index":0,"delta":{"type":"text_delta","text":"Hello"}}
```

A client should confirm that `delta.type` equals `text_delta` and then read `delta.text`.